`source_card` and `group` are block types in `lesson.json`, the content file of the `k12-lesson-plan-creation` skill in anthropics/k12-teacher-skills. A `source_card` holds a primary or secondary source excerpt students read, with its title, author and date plus the excerpt text. A `group` keeps a task's prompt, stimulus, supports and answer box together so that a page break never separates them.

```
{type: source_card, title, author?, date?, origin?, excerpt}
{type: group, blocks[]}
```